The user profile ID on a Claude API request, the `uprof_` value for an end customer, is handled according to its state. With no ID, the request isn't attributed to any end customer. With a malformed or unrecognized ID, the Claude API rejects the request with a `400`. If a conversation switches partway to or from a `passthrough` ID, which belongs to a company buying API access from you, the conversation can lose its earlier thinking blocks.